`updated_at` on the Anthropic Terraform provider's `anthropic_beta_telemetry_destination` data source is the time of the last change to an OpenTelemetry destination's configuration or state. Its rules are specific. Changes to `delivery_health` don't move it. An update that sets a header value always moves it, even when the value matches the previous one. An update that changes the destination's workspace list moves it, but adding or removing a single workspace on that list does not.

```hcl
output "updated_at" {
  value = data.anthropic_beta_telemetry_destination.example.updated_at
}
```